**Why the waiting-sessions alert can go quiet**

About 2 minutes after the last orchestrator in a namespace loses its connection, `ClaudeOrchestratorSessionsWaiting` stops firing. This matters for Claude Code self-hosted environments that use on-demand runners, where the orchestrator is the process that starts runners as sessions queue. A quiet waiting-sessions alert can therefore mean a disconnected orchestrator and not an empty queue. To cover that gap, leave the sample rule `ClaudeOrchestratorDisconnected` in your Prometheus rule files beside it. Self-hosted environments are in public beta for Team and Enterprise plans.